The reviewer's `system` prompt can dictate an evidence-based report format in a Claude Managed Agents (beta) multiagent team. For a concurrency reviewer, it limits attention to the files the agent is pointed at, requires three parts per finding (file:line, the triggering interleaving, a suggested fix) and demands a plain statement when nothing turned up. One such prompt, for `client.beta.agents.create` in the Python SDK:

```python
system="Review only the files you are pointed at. Look for concurrency bugs: unsynchronized shared state, lock ordering, non-atomic read-modify-write, retries without idempotency. Report each finding as file:line, the interleaving that triggers it, and a suggested fix; say plainly if you found none."
```